**Q: Typical shapes for a Claude Code plugin? And is any file common to all of them?**

Anthropic's plugin-structure skill, found in the plugin-dev plugin of the claude-plugins-official repository, describes three common layouts:

- **Minimal plugin**: a single command with no dependencies.
- **Full-featured plugin**: every component type, including commands, agents, skills, hooks and an `.mcp.json` file.
- **Skill-focused plugin**: skills and nothing else.

One file appears in all three: the manifest, which defines the plugin's metadata and configuration and lives at `.claude-plugin/plugin.json`. The layouts differ in which component directories and files sit beside the `.claude-plugin/` folder at the plugin root.